Maintainers of an open-source terminal client for Claude keep a README table with one row per feature: endpoint, release status and data handling. A contributor has just added a live line that reports what the agent found between tool calls, and its row is blank.

The feature is progress updates, short notes written between tool calls by models such as Claude Opus 5.5. The client shows them by setting `thinking.display` to `"updates"` on the Messages API. The row reads as follows:

| Endpoint | Status | Zero data retention |
| --- | --- | --- |
| `/v1/messages` with `thinking` | Beta, `thinking-display-updates-2026-08-18` | Eligible; restrictions apply to Covered Models |

The last cell needs both halves. Progress updates are eligible for zero data retention, yet writing only "eligible" would drop the restrictions that apply to Covered Models.